# Read deny rules in Claude Code

A Read deny rule in `.claude/settings.json` hard-blocks Claude Code from reading specific files. For `.env` files, the rule looks like this:

```
"Read(.env*)"
```

A denied file can't be read even if you accidentally ask for it. Without such a rule, Claude already reads only the files it needs for the task and doesn't scan the whole repo, but the deny rule is what turns that into a firm block for secrets.